**Q: We're building our own mute and camera buttons on the Zoom Video SDK. After turning the camera back on, I think I have to render my video again. Am I right, and what about mute?**

You're right, going by the custom video guide in the partner-built Zoom plugin for Claude. Its camera toggle checks `stream.isCapturingVideo()`. If video is on it calls `stopVideo()`, and otherwise it calls `startVideo()` and then `renderVideo()` to redraw the local video. Mute is simpler: check `stream.isAudioMuted()` and call the opposite action.

```javascript
const stream = client.getMediaStream();

if (stream.isAudioMuted()) {
  await stream.unmuteAudio();
} else {
  await stream.muteAudio();
}

if (stream.isCapturingVideo()) {
  await stream.stopVideo();
} else {
  await stream.startVideo();
  await stream.renderVideo(myCanvas, myUserId, 1280, 720, 0, 0, 3);
}
```

The guide puts these in two functions, `toggleMute` and `toggleVideo`, each updating its button afterward.